Developers who write their code in Apple's Xcode IDE, an integrated development environment, can get Claude's help with three kinds of work there: completing code, debugging it and refactoring it. The integration that does this is named Claude in Xcode. When a company on Claude Enterprise has engineers working in Xcode, this is the developer tool that matches their editor.